Salesforce worked with Anthropic on safeguards for frontier models, and Meir Amiel, its President and Chief Trust and Infrastructure Officer, explained why in an Anthropic interview published December 18, 2026. He said, "Our customers have trusted us with their data for more than two decades." According to Amiel, that experience was exactly the reason Salesforce wanted to help think the problem through with Anthropic and not stay out of it.